# Three decisions before writing code on Claude Platform

The Claude models that power claude.ai and Claude Code are also open to your own software. Claude Platform is the programmatic route to them, and a new project on it begins with three choices.

**Which model.** Claude Opus 5.6 is the recommended starting point for most workloads when nothing points elsewhere. Claude Fable 5.2 is the step up. It suits demanding reasoning and long-horizon agentic work, and it is also the answer when evals (your own tests of output quality) on Claude Opus 5.6 at higher effort still miss the target. An organization that uses zero data retention needs to review the data retention requirements before settling on either of these two models.

**Who runs the loop.** An agent works through a tool loop, the repeated cycle of model calls and tool runs. On the Messages API, which offers direct access to the models, that loop is your code. So is the conversation history, and any sandbox is one that you supply. This arrangement favors single-turn responses and low-level control. Claude Managed Agents takes the other side of each point. It is a prebuilt agent harness on managed infrastructure, intended for complex, long-running agents. Anthropic operates the tool loop and multiagent orchestration, sessions hold history and files, and the sandbox is either an Anthropic-hosted Linux container or one that you host yourself.

**Which language.** Anthropic maintains client SDKs for Python, TypeScript, C#, Go, Java, PHP, Ruby and Rust, with the Rust SDK in beta. Streaming, retries and error handling come built into them.